**Questions and answers: learning resources and customer examples for Claude in finance**

*Where can a finance professional find step-by-step instruction on Claude?*

Claude.com hosts finance tutorials written as step-by-step guides. Among other topics, they walk through Excel-based modeling, installing the financial services plugins, financial analysis workflows, and using PitchBook and FactSet for research.

*What is the Claude skills catalog, and who contributes to it?*

The catalog is a public collection of skills from Anthropic, and its skills are community-contributed. Anthropic's guide to Claude for the financial industry describes it as useful for locating pre-built skills before you author one of your own.

*Is there an example of Claude being used in insurance?*

Newfront is one. Anthropic's case study is titled "Newfront modernizes insurance experiences with Claude." Its summary describes Newfront as a modern insurance brokerage that relies on Claude to automate tedious insurance tasks and to give instant support to its 20% market share of US unicorn startups.

*Is there an example involving asset managers or investment banks?*

Hebbia serves both. According to Anthropic's summary, Hebbia is an AI platform for knowledge work that is built on Claude. It serves over a third of the top 50 asset managers, as well as Tier 1 investment banks and law firms. The title of that case study states the result: "Hebbia helps knowledge workers save thousands of hours with Claude."